Eliminating an immediate hazard to trial participants is the stated exception to a rule on protocol deviations and changes. Otherwise these need prior agreement from both the funding agency and the sponsor of the Investigational New Drug (IND) or Investigational Device Exemption (IDE), along with documented Institutional Review Board (IRB) approval. The person who assures this is the Principal Investigator, according to the second template compliance statement in the clinical-trial-protocol skill from Anthropic's anthropics/healthcare GitHub repository.